**An old snippet pairs `server-side-fallback-2026-06-01` with `fallbacks` set to `"default"`. Right combination? And can I run it on Bedrock?**

Wrong on the first count, and no on the second. Claude's server-side `fallbacks` come in two forms, the `"default"` value and an array. The June beta, `server-side-fallback-2026-06-01`, is listed only for the array form. For `"default"`, send `server-side-fallback-2026-07-01`, which covers the array form too.

As for where it runs, the first-party Claude API is the only confirmed platform, and the feature is in beta there. Amazon Bedrock, Vertex AI and Microsoft Foundry do not support it. Claude Platform on AWS is unconfirmed, and the SDK middleware is the route to use on that platform.